A maintainer of the Anthropic SDK for Rust keeps leaving the same comment on pull requests and wants to write it down once for every reviewer. The place for it is REVIEW.md in Anthropic's anthropic-sdk-rust GitHub repository, the file of code-review instructions. It lists what to report as "Important", alongside functional bugs, and what not to report.

Where she edits the file depends on the kind of rule, because a generator writes most of it. A rule for reviewing the repository's hand-written code goes under the heading "This repository's own rules", which has its own list of things to report and its own list of things to leave alone. A change anywhere else in REVIEW.md belongs in the generator, so she would make it there instead of editing the file by hand.